`session_thread_id` on a cross-posted request in Claude Managed Agents (beta) tells the client which subagent thread the request came from. In a multiagent session, a subagent runs in its own thread, and when it needs the client the request is also posted to the primary thread. Three situations trigger this: a tool call paused for approval under `always_ask`, a call paused under `auto` with no determination, and a custom tool call awaiting its result. The client therefore has only the session stream to watch.